Every time an accountant in Porto begins a spoken conversation with Claude, she opens by asking it to talk in Portuguese. A setting does this job instead: Claude's voice mode has its own language option, and Portuguese is among the supported languages, in beta like all languages other than English. On her phone, in Claude Mobile, she goes to Settings > Voice and dictation and taps "Language" under Voice mode. At her work computer, on the web or in Claude Desktop, she opens Settings > Capabilities and finds Voice > Spoken language. If Voice doesn't appear under Capabilities, she goes to Settings > General and then Voice > Language. These language settings apply on all plans, so she doesn't need a paid subscription to choose Portuguese.